**How many fields must change to free a bucket from a workspace?**

One or two, depending on how many refer to it. A Claude workspace using Enterprise Frontier Safeguards (EFS, in beta) has two places where a customer-owned Amazon S3 bucket can appear, and detaching through the Admin API covers every place that names it. Each such field gets the value `{"type": "internal"}`. Separate calls aren't needed, because one workspace update request can carry both changes. The fields to inspect are `inference_data_privacy.safeguards_storage` and `inference_data_privacy.transcripts_storage`.